"Turn your fund into something you can talk to." is the tagline of a Claude marketplace plugin meant for fund managers. The idea behind the line is that a manager asks questions about a fund by prompt. The plugin that carries it is AngelList's, it runs on AngelList MCP (Model Context Protocol), and its listing is at claude.com/marketplace/plugins/angellist.